**Keeping Claude from treating unfinished work as done**

A model such as `claude-opus-5-6` can take a slow tool call as finished if the immediate reply looks like an outcome. On the Claude Messages API, async tools separate the two roles: one brief block acknowledges the call, and late results sent afterward carry what the work produced. Text that comes from outside your control doesn't belong in the acknowledgment. That acknowledgment is the call's first running result, the `tool_result` whose `status` is `"running"`, and it should stay brief.